Authentication to the Tunnels API during setup of a Claude Platform MCP tunnel (research preview) rests on a token exchange: an OIDC JWT is traded through your federation rule. Troubleshooting a failed exchange follows Workload Identity Federation, since the ways it can fail (lifetime, JWKS, issuer, audience, subject) are identical. The part of the stack performing the exchange is the setup component, deployed as a Helm Job or as the Compose `setup` service.